A real-estate site writes short listing blurbs and has a cost-saving switch that turns the model's reasoning off. Pointed at Claude Opus 5.5, the switch makes each request fail with a 400 error, even at the lowest effort level.

Adaptive thinking on Claude Opus 5.5 is always on and cannot be switched off. Any request carrying `thinking: {"type": "disabled"}` gets the 400 error, whichever effort level accompanies it. The primary control for how much Claude Opus 5.5 reasons and what a request costs is the effort parameter, where lower levels give up some capability for faster, cheaper responses. The switch should stop sending the disabled setting and lower effort.

```python
# Python SDK
client = anthropic.Anthropic()

response = client.messages.create(
    model="claude-opus-5-5",
    max_tokens=4096,
    messages=[{"role": "user", "content": "Write a blurb for a two-bedroom flat."}],
    output_config={"effort": "low"},
)
```